As a sub-step, `/claude-api build-eval` hands control back instead of pointing onward. Four claude-api skill workflows can send a user to it: `/claude-api hillclimb`, `/claude-api cost-optimize`, `/claude-api latency-optimize` and `/claude-api migrate`. In that situation the commit decision still gets finished, whether the user commits the eval, commits it with transcripts or leaves it uncommitted. Work then resumes in whichever workflow made the call.